Sometimes Claude decides that a query calls for a tool and builds a request to use one. An application calling the Claude API needs a way to recognize that case so that it can run the tool. According to the reference answers used for evaluation in the Claude Cookbook RAG (retrieval augmented generation) guide of July 2, 2024, the indicator is the response's `stop_reason`, which is set to `"tool_use"`.